**Seeing which budget future hurts most before a board call**

Someone with a board call coming up often needs to know at a glance which of several financial futures hurts most. Cloning spreadsheet tabs and re-cutting the numbers for each case is tedious work. A quicker route is to describe the budget in a sentence in a Claude app chat, along with the change that might happen. Claude answers with a side-by-side scenario comparison: one stacked bar chart per scenario, with a toggle for flipping between dollars and percentages.